The `.json` ending on a brewery's batch log seemed like enough labeling, so its developer opened the file as a Node read stream and handed that straight to the upload call. The upload worked, but it went out as generic binary data.

The Anthropic TypeScript SDK accepts an `fs.ReadStream` for a file upload. A stream has no content type, though, and the SDK sends any upload without a type as `application/octet-stream`. The SDK's `toFile` helper wraps the stream and lets the developer choose the type:

```typescript
import fs from "node:fs";
import Anthropic, { toFile } from "@anthropic-ai/sdk";

const client = new Anthropic();

await client.files.upload({
  file: await toFile(fs.createReadStream("/path/to/file"), undefined, {
    type: "application/json"
  })
});
```

The second argument, the file name, is left `undefined` here, and `type` goes in the third. The batch log now reaches the Claude API as `application/json`.